On a livestream overlay that shows an agent's trivia commentary, a typing indicator sometimes runs forever after the host interrupts the agent. The developer has been clearing it with a manual reset button.

Claude Managed Agents (beta) provides a proper closing signal. If a turn errors or is interrupted, the buffered `agent.message` that normally replaces a live preview might never arrive, but `span.model_request_end` still does. At that point no more deltas are coming, so every preview still in the map should be closed. In Python:

```python
match event.type:
    case "span.model_request_end":
        for event_id in previews:
            print(f"closing preview for {event_id}")
        previews.clear()
```

Here `previews` maps event IDs to preview snapshots, and entries are removed as their buffered messages arrive. The overlay stops the indicator inside that loop. Leftover text is only a prefix of the response and should never be treated as final.